**At what point in an MCP tunnel upgrade am I allowed to touch `values.yaml` or `.env`? And when does our internal registry come in?**

Both wait for verification. In a Claude Enterprise MCP tunnel upgrade, leave every file of the install unchanged until the new release passes the cosign checks for its three artifacts: the Helm chart, the `tunnel-gateway` image and the `tunnel-client` image.

When all three verify, deploy by exactly those digests. That's also the moment to copy the release to your private registry, if you use one. Should fewer than three verify, don't deploy the release, and fix the verification failure before going further.